**The `description` field and marketplace discovery**

The `description` field in a Claude Code slash command's YAML frontmatter should be descriptive, according to the marketplace guide in the plugin-dev plugin's command-development skill (anthropics/claude-plugins-official). The guide treats this as part of command discovery in a marketplace and contrasts a good example with a bad one.

```markdown
---
description: Review pull request with security and quality checks
---

<!-- GOOD: Descriptive name and description -->
```

```markdown
---
description: Do the thing
---

<!-- BAD: Vague description -->
```